**Matching tools by meaning instead of keywords**

Keyword matching depends on the words that a request and a tool definition share. To compare what the two texts mean, the Claude Cookbook's Python recipe "Tool search with embeddings" first turns every tool definition into an embedding vector, a numeric representation of its meaning. That conversion has to happen before any query is run. Finding tools for Claude by comparing meanings in this way is called semantic tool search.